The backend developer of a dog-walking marketplace has a plan for a cautious upgrade: move reads and uploads of Claude's instruction folders to the regular Python client path, but leave removals on the preview path, hoping it stays the gentler one.

That split offers no protection. The folders are Agent Skills, and after migrating off the `skills-2025-10-02` beta, deleting a Skill through `client.skills` or through `client.beta.skills` has the same result: one call removes the Skill and all of its versions. From Python SDK 1.2.0 onward, `client.beta.skills` no longer sends the `skills-2025-10-02` header, and that header was the reason a delete returned a 400 error while versions existed.

The developer can pick either namespace for deletes on 1.2.0 or later, and any safeguard, such as asking an admin to confirm, has to be written into the marketplace's own code before the call.